A chief architect must tell her board why a platform design approved half a year ago should already be replaced. Harvey's experience is a precedent. At a May 2026 Code with Claude event, Niko Grupen, Harvey's Head of Applied AI, said each new wave of model capabilities required a full re-architecture of the platform. The waves were emergent reasoning, agentic automation, and planning and orchestration. "The Claude Code guide for startups" (August 20, 2026) quotes him saying that six months earlier he would have given a fundamentally different description of Harvey's architecture. He continued: "If we hadn't been willing to say 'Hey, we need to scrap this and go agent native' we simply could not have these capabilities in our platform right now."